# Code review: a custom tool handler for Claude Managed Agents

This plain Python handler receives `agent.custom_tool_use` events, which a Claude Managed Agents (beta) session emits when the agent calls a client-run tool. The helpers are the application's own.

```python
def on_custom_tool_use(event):
    wait_for_idle()
    if event.get("evaluated_permission", "allow") == "allow":
        output = run_tool(event["name"], event["input"])
        send_result(event["id"], output, event.get("session_thread_id"))
```

**1. It waits for idle on every call.** When `evaluated_permission` is present, act immediately: run the tool and send `user.custom_tool_result` on `allow`, send `user.tool_confirmation` on `ask`, and skip the tool on `deny`. A session with other work stays `running`, so `session.status_idle` may come far later or never.

**2. It treats a missing value as `allow`.** The field can be absent, for example on events recorded before custom tools carried a permission policy. That is not a decision, and the server may have refused the call. Run it only once a `session.status_idle` lists its id in `stop_reason.event_ids`, even if that takes long or never happens.

**3. It echoes `session_thread_id`.** The field only marks an event cross-posted from a subagent's thread to the primary thread's stream. The server routes the result by `custom_tool_use_id`, so clients do not send it back.

**4. Nothing handles early closure.** The server can close a call before the client answers, such as at an interrupt. A result for the id that this client never sent then shows up on the calling thread. From that point, do not start the tool, stop it if it is running, and send nothing more for that id.

```python
def on_custom_tool_use(event):
    decision = event.get("evaluated_permission")
    if decision == "allow":
        run_and_send_result(event)
    elif decision == "ask":
        confirm_then_run_if_allowed(event)
    elif decision is None:
        hold_until_listed_in_idle(event["id"])
    # "deny": do not run the tool
```

The revision still needs a separate listener for point 4.